`traces.endpoint_url` is a read-only String in the Anthropic Terraform provider's `anthropic_beta_telemetry_destination` data source. It gives the full URL that the API posts traces to, exactly as it was registered, or `null` when the destination has none. A `null` value means the API builds the address itself: it takes the destination's top-level `endpoint_url`, the base URL of the OTLP/HTTP endpoint, and appends `/v1/traces`.